Heavy Claude users can reach an individual spending limit early in the month even though colleagues in the same group have budget left over. Anthropic presents pooled budgets as its answer to that mismatch for Enterprise accounts. According to Anthropic's changelog, giving the group one shared monthly amount makes those heavy users less likely to run into an individual limit early while others leave budget unspent.